Listen first, then speak: that is the sequence for a basic TypeScript client that streams a Claude Managed Agents session and answers its custom tool calls. The user's request, a `user.message` event, goes out only once the stream is open, and the client then reads events one at a time.

```typescript
const stream = await client.beta.sessions.events.stream(session.id); // step 1
await client.beta.sessions.events.send(session.id, {                 // step 2
  events: [{ type: "user.message", content: [{ type: "text", text: "..." }] }],
});
for await (const event of stream) {                                  // step 3
  // handle agent.custom_tool_use and session.status_idle here
}
```

Step 1 is the beta method `client.beta.sessions.events.stream`. Its stream may fail or end early without an error, which calls for reconnecting.